A warning can appear on the Claude for Government **Config** page beside a value that was saved long ago, because release 2026.12.02.1 added checks that cover earlier values as well as new ones. These warnings don't prevent saving. An address with `/v1/logs`, `/v1/metrics`, or `/v1/traces` at its end is flagged in the **Telemetry endpoint** setting. An entry that begins with something other than `~`, `/`, a drive letter, or a folder variable like `%OneDrive%` is flagged in **Allowed workspace folders**.